**Q: I'm nervous about cost when one task fans out to many agents. Can I cap spend in Claude Managed Agents, and can I add the cap once a session is going?**

A session budget caps the session's spend, including workflow runs, the background programs that run many agents. Set it when you create the session, because you can't add one to an existing session. The amount is in cents, so "500" is $5.

When the session reaches the budget, its runs pause. Runs that the budget paused resume when you raise or remove it, unless an interrupt also paused them. In that case, changing the budget doesn't resume them. Managed Agents is in beta, and workflow runs need the `multiagent_20261001` type, which isn't available on Amazon Bedrock.